Did the reply conclude by itself, or did a custom stop sequence end it? The Claude API answers that question in each Messages response. If Claude brought its answer to a natural close, the `stop_reason` field, which reports the cause for generation ending, holds `end_turn`. If the output instead ran into a custom stop sequence, the same field holds `stop_sequence`. A developer who logs `response.stop_reason` in the TypeScript SDK can therefore separate replies that completed normally from replies that a stop sequence cut short.